**Once the Word file is converted to markdown, can't Claude just note the line numbers there to find each spot in the XML?**

No, the docx skill says not to use markdown line numbers, because they don't map to the XML structure of the Word document. It recommends four other ways to locate a change. Claude can use section or heading numbers such as "Section 3.2" or "Article IV", or paragraph identifiers if the paragraphs are numbered. It can also use grep patterns built on unique surrounding text, or the document's structure, such as "first paragraph" or "signature block". This guidance is part of the skill's redlining workflow for tracked changes, printed in Anthropic's November 2025 article on creating Skills.